**Q: I'm new to the Claude API's advisor tool. I asked the advisor to stay under 100 words and it went over. Is that a bug?**

That is expected. The advisor tool (beta, type `advisor_20260301`) has your executor model consult a stronger advisor model, and a word limit written in the prompt is only a soft constraint on that advisor. It can exceed the number. The practical fix is to request roughly 80 percent of your true ceiling, so for 100 words you would ask for 80:

```text
(Advisor: please keep your guidance under 80 words. I need a focused starting point, not a comprehensive plan.)
```

When a limit has to be guaranteed, set `max_tokens` on the advisor tool definition in the Messages API. That cap counts tokens, not words.